Finishing the edits does not finish a move from 0.x to the `anthropic` Python SDK 1.x. The searches that first located old patterns get run again on the same files. A configured type checker is run where the project has one, and the tests are run when they need no credentials. Those two depend on the project, but the compile check must pass in every case, and it is done with `compileall` (`<scope>` is the migrated path).

```bash
python -m compileall -q <scope>
```